The Video SDK Unity runbook in the partner-built Zoom plugin (part of Anthropic's knowledge-work-plugins repository) carries a warning about naming: "SDK/API names can drift by version; validate current names against docs/raw-docs before release." The official docs it lists as checkpoints are https://developers.zoom.us/docs/video-sdk/unity/ and https://marketplacefront.zoom.us/sdk/custom/unity/index.html, and it also points to raw docs in the repo.